**Q: TypeScript Agent SDK. Added a folder via `addPlugins`. Repeat it on every `reloadPlugins()` call?**

No. Once a folder has been added, it belongs to the session. Each later `reloadPlugins()` call has Claude Code reload it together with the other plugins, so you leave it out of `addPlugins` from then on.

```typescript
// q is the Query object that query() returned
await q.reloadPlugins({
  addPlugins: [{ type: "local", path: "/opt/my-app/plugins/reports" }]
});

// Later: the reports plugin is reloaded with the rest
await q.reloadPlugins();
```

You do pass the folder again when it was never added: the first call rejected, it resolved with `held: true` because of `holdOnCacheImpact`, or the executable ignored the option. `addPlugins` requires Agent SDK v0.3.301 or later and Claude Code v2.1.301 or later.